So that Claude has a solid curriculum base to work from, and need not generate teaching material from scratch, it can be connected to resources that subject experts have both written and quality-assured. This is the claim made in the Claude marketplace listing for the Oak National Academy connector, which describes Oak's resources as "Made by teachers, for teachers".